**My plan is to save the Salesforce connector in Claude Tag now and switch it on for the sales channel next week. It stays off until I pick channels, right?**

It doesn't, if this is your first Salesforce credential. The first credential you add for a service from the **Claude's connectors** tab (under **Organization settings > Claude Tag**) is on in every workspace and channel the moment you save it. From then on, Claude can read Salesforce records in all of those channels, within what the integration user's Permission Set allows.

To keep the reach narrower, such as the sales channel only, settle where the new connector applies before you save it. Saving happens when you click **Connect** in the connect form.